**My CI cleanup job sets `deletion_protection = false` and goes straight to destroy. Is that enough?** *It removes a test agent and environment built with the Anthropic Terraform provider.*

You need an apply between the edit and the destroy. The Anthropic Terraform provider (in beta) turns deletion protection on by default, and `terraform destroy` stops with an error until protection is off. Add this line to each resource block:

```hcl
deletion_protection = false
```

Then run both commands in this order:

```bash
terraform apply
terraform destroy
```

The two Claude Managed Agents resource types end differently. Destroy deletes the `anthropic_beta_environment`, the cloud container where tools run. The `anthropic_beta_agent` is archived instead of deleted, so write any post-cleanup checks with that difference in mind.